# Readiness checklist: serving customer administrators with Enterprise Managed Auth

Enterprise Managed Auth (EMA) lets organizations on Claude Team and Enterprise plans connect users to an MCP connector automatically, once an administrator registers a trusted issuer of identity assertions. Registration happens either in the connector product's own admin settings or from Claude through express admin setup, the recommended route. Check these items before customers arrive.

**Settings for each workspace (the customer's tenant in your product)**

- [ ] Administrators of the workspace are the only people with access to the EMA settings.
- [ ] EMA can be turned on and off per workspace.
- [ ] Trusted issuer URLs can be set and removed; the field requires `https` and accepts Claude issuer URLs.
- [ ] The tenant ID, if the product has one, is displayed for copying.
- [ ] You have decided whether to allow multiple issuers. Doing so helps customers with several Claude organizations, as each one has a separate issuer.

**Documentation**

- [ ] A published guide takes administrators through those settings and shows how to enter a Claude issuer URL.
- [ ] The guide's URL is on your directory listing, so Claude displays the link during auto-connect setup.

**Okta**

- [ ] If the product has an Okta Integration Network app, you have worked with Okta to enable Cross App Access (XAA). Skipping this leaves customers creating a custom Okta app for your product.

**Client used for express admin setup**

- [ ] If you want Claude to run the setup with the `/confidential_client` form of `https://claude.ai/oauth/mcp-oauth-client-metadata`, you have emailed your issuer URL to `mcp-review@anthropic.com`.
- [ ] While Anthropic's confirmation is pending, the client that Claude uses today still receives the setup scope, `ema_issuer:manage`.